`syncClaudeAiPlugins` and `syncClaudeAiSkills` are two Claude Code settings that apply to terminal sessions. With `syncClaudeAiPlugins` you can stop loading the plugins enabled on your claude.ai account and also stop downloading new ones. With `syncClaudeAiSkills` you can stop downloading the skills enabled on your claude.ai account. Each key is accepted in user settings (`~/.claude/settings.json`), local settings (`.claude/settings.local.json`) or managed settings deployed by an organization. The project file `.claude/settings.json` is not in their scope.